Two friends compare notes over lunch. Sana is a freelance developer who pays for her own Claude plan, and Ben is an engineer whose employer is on Claude's Team plan. Each has built an integration and wants it publicly listed, and each wonders who is allowed to send it in.

Both integrations are MCP servers, which appear in Claude as connectors, and the listing they want is in Claude's directory. Anyone on a paid Claude plan can submit a connector to the directory for review, so Sana can submit hers herself. Team and Enterprise plans work differently: there, an Owner submits. Unless Ben is an Owner of his organization, he needs to ask one to make the submission. In both cases the connector is published only after Anthropic approves it.